A real estate brokerage groups Claude configuration events by Slack channel for an internal report. The developer's code reads `agent_id` from every event, and all Bundle attachments land in an "unknown channel" bucket.

In Claude Tag's Activity Feed events, the field that holds the agent ID (the `cagt_` ID of a Slack channel or workspace) depends on the event type:

* `ccr_agent_created`, `ccr_agent_updated` and `ccr_agent_deleted` hold it in `agent_id`.
* `ccr_agent_proxy_profile_bound` and `ccr_agent_proxy_profile_unbound`, recorded when a Claude Tag Bundle is attached or detached, hold it in `scope_id`.

Reading `scope_id` for those two events fixes the grouping. To show which Bundle was involved, the report reads `profile_id`. Each Claude Tag `ccr_agent_proxy_` event holds the Bundle's `id` there, except for some replaced secrets. The Claude Tag API is in beta and limited to Claude Enterprise organizations.